Code review, documentation and analysis are the uses that Anthropic's plugin-dev command-development skill gives for a Claude Code slash command that examines code and leaves it unchanged. Such a command sets `allowed-tools: Read, Grep` in its YAML frontmatter, the settings block at the top of the command file, and pairs that with a body beginning "Analyze but don't modify...". The skill's `simple-commands.md` calls this Pattern 1, Read-Only Analysis.